**Saying "cheap matters most" in numbers**

Priya runs a server that tags thousands of product descriptions using the connected app's model. The job is simple, so she wants an inexpensive model. A colleague set the cost value near zero, assuming that a low number meant a low price.

He had it backwards. Model preferences in Model Context Protocol (MCP) Sampling, the feature for requesting generations through a client, use three normalized priorities from 0 to 1. A higher `costPriority` prefers cheaper models, a higher `speedPriority` prefers faster, lower-latency models, and a higher `intelligencePriority` prefers more capable models. Priya's needs could read:

```json
{ "costPriority": 0.9, "speedPriority": 0.5, "intelligencePriority": 0.2 }
```

The client uses these values to pick from its available models. As of protocol version `2026-07-28`, Sampling is deprecated: new implementations should not adopt it, and existing ones should migrate to LLM provider APIs.